How an engineering team's processes and structure change after agentic coding becomes its default way of working was the subject of a talk at Code w/ Claude SF 2026. The team in question was the one building Claude Code, and the speaker was Fiona Fung, whose title was Director of Engineering for Claude Code and Claude Cowork. The written account of her talk is called "Running an AI-native engineering org."